**How to page through and filter a long chat with the Compliance API**

These steps apply to Claude Enterprise organizations calling the Get chat messages endpoint with a Compliance Access Key that holds `read:compliance_user_data`. Admin API keys receive 403 Forbidden here.

1. **Decide whether paging is needed.** Leaving `limit` out gives you the chat's complete message set in a single response. For a very long chat, use `limit`, `after_id` or `before_id` instead.

2. **Choose a time window.** Both `created_at.*` and `updated_at.*` bounds are accepted, each with the suffixes `gt`, `gte`, `lt` and `lte`.

3. **Choose a direction.** The `order` parameter takes `asc` or `desc`.

4. **Send the request.** This cURL call asks for up to 100 messages created on or after a given moment, in ascending order:

```bash
curl --fail-with-body -sS -G \
  "https://api.anthropic.com/v1/compliance/apps/chats/claude_chat_01H5CWunD7RpVJ5bHa8RCkja/messages" \
  -H "x-api-key: $ANTHROPIC_COMPLIANCE_ACCESS_KEY" \
  -H "anthropic-version: 2026-10-21" \
  --data-urlencode "created_at.gte=2026-04-10T00:00:00Z" \
  --data-urlencode "order=asc" \
  --data-urlencode "limit=100"
```

5. **Read the response.** Messages are in `chat_messages`, which is sorted by `created_at`. Next to that array sit the chat's own metadata, such as `name`, `model`, `user`, `project_id` and `tags`, and the cursor fields `has_more`, `first_id` and `last_id`.

6. **Interpret timestamps by role.** A user message's `created_at` is its send time, whereas an assistant message's `created_at` is the time Claude completed the message. Keep that difference in mind when picking a `created_at.lt` or `created_at.lte` boundary, since a reply is stamped at the end of its generation.